**I have four quarterly earnings PDFs from Apple. Can I split the reading work across several cheaper Claude calls, or does one big model need to read everything?**

You can split it. The Claude Cookbook recipe "Using Haiku as a sub-agent" (published March 13, 2024) does exactly this in Python. In its Step 5, Claude Haiku 5.5 models act as sub-agents, meaning worker calls that each handle one piece of the job. Every sub-agent call receives a single quarter's earnings PDF and extracts the relevant information from it. The instructions they follow are an extraction prompt that Claude Opus 5.5, acting as orchestrator, generated earlier from the user's question about Apple's 2023 net sales. Opus 5.5 later synthesizes the answer from the extractions.